Priyanka maintains billing code in a repository with several million lines. Lately her Claude Code sessions use more tokens than she expects, and the answers seem less sharp. Claude reads files from teams she never deals with and carries instructions that have nothing to do with invoices. She wonders whether the repository is simply too big.

Size is not the barrier, since Claude Code works in codebases of any size. The trouble is that its defaults are tuned for smaller projects. In one huge repository, or a monorepo with many packages, those defaults can fill the context window with instructions and file reads unrelated to the task, which costs tokens and degrades Claude's performance. Priyanka's fix is to scope Claude to the part of the code that her task touches, for example by launching `claude` from the billing directory and splitting instructions into per-directory CLAUDE.md files.